A marketing agency asks its developer, Amara, for something that produces short videos and publishes them to social platforms. Her first sketch is one giant "make and post a video" function, but clients keep asking for variations it cannot cover.

An agent built with the Claude API fits, in which Claude receives a goal and tools and decides how to use them. The best practice is to provide tools that Claude can combine in creative ways. A social media video agent might include four:

- `bash` gives access to FFMPEG for video processing.
- `generate_image` creates images from prompts.
- `text_to_speech` converts text to audio.
- `post_media` uploads content to social platforms.

Because Amara supplies separate pieces rather than one fixed function, Claude can assemble them differently for each request, from creating and posting a video to showing a sample image first.